**If I mark a workspace folder "Read only" for Claude Desktop, is it fully locked against changes?**

*I set our shared specs folder to read only in the org settings. So nothing Claude does can modify it, right?*

Not quite. On the Enterprise plan, the workspace folder control in Organization settings > Capabilities (beta, needing Claude Desktop 4.29.0 or later) lets an owner mark an allowed folder "Read only," but that mark restrains only Claude's file tools. Those tools can't change files there. In Claude Desktop's Code tab, however, commands, MCP servers and hooks can still alter the read-only folder, and they can also reach other folders. Treat the mark as a limit on one set of tools. It won't protect your specs folder from everything a Code tab session runs.